Tidying a config file for an aquarium feeding scheduler, a hobbyist finds a value that ends in a date and takes it for a license code that may have expired. The scheduler has an agent that runs pump scripts on a computer beside the tank.

The value, `managed-agents-2026-04-01`, is a Claude API beta header. Such headers exist for early access: they let a developer use experimental features and new model capabilities before those become part of the standard API. This one is required for Claude Managed Agents, including the prebuilt self-hosted workers that run a session's tool calls on the developer's machine. Those workers are in beta on every model, on both the Claude API and Claude Platform on AWS.

The line should stay exactly as written. A comment beside it can say that it opts the scheduler into a feature outside the standard API.